Under Claude Managed Agents, Anthropic hosts three things on the developer's behalf: the agent loop (the repeating cycle that drives an agent's work), tool execution, and the runtime. No other path for building with Claude hands over as much. By comparison, a Messages API developer writes the loop and runs tools and infrastructure, and a Claude Agent SDK developer operates the process.